Two colleagues at an engineering consultancy compare notes: one was asked to approve new rules for Claude's automatic approval decisions, and the other never saw a prompt. Tomás, their administrator, wants to know why.

In Claude Desktop on 3P (third-party mode), those rules live in `autoModeRules` (since version 6.28899.2), which tells Auto mode what to trust, block and allow. The key is marked consent required. When a bootstrap server, a server that returns configuration to the app, delivers the value, it applies only after the user approves it. The exception is a device where machine-scoped device management set that server's address. The `trustBootstrapDelivery` key overrides this default.

Tomás can also avoid the prompt by choosing another route. A value set in an MDM profile, the local configuration file or the Enterprise Admin Console needs no approval.